**Decision guide: does "Ship your first Managed Agent" match what you want to learn?**

Code with Claude lists a session titled "Ship your first Managed Agent," built around Anthropic's Managed Agents platform. The questions below compare common goals with what its description offers.

*Do you want something that runs at the end?* The description says you leave with a running agent. You build and ship a working incident-investigator agent, an agent made to investigate incidents, on Managed Agents.

*Are you looking for a compact first build?* Six functions hold the entire project. Within them you define an Agent, an Environment and a Session, the three named pieces you set up on the platform. The same six functions also stream events and wire up custom tools.

*Is your aim to understand how the platform operates?* Alongside the working agent, the description lists the mental model for the server-side loop as something participants take away.

*Do you mainly need subagents, vaults or memory?* The description names these three as examples of production features, and what it promises for them is a roadmap. It does not list them among the things covered by the six functions.

Taken together, the session describes one deliverable you build yourself, the incident investigator, and two things you carry into later work on Managed Agents: an understanding of the server-side loop and a roadmap toward production features.